Launch is a week away for a home internet provider's support chatbot, built on the Claude API with `claude-opus-5-6`. The developer typed in a dozen questions about router setup, liked the answers, and was then asked by a manager how she knows that the bot is ready. She has nothing to show beyond her impression.

Prompts for a Claude customer support chatbot often need testing and optimization before they are production ready. Readiness is determined through a systematic evaluation process that combines quantitative methods, which produce numbers, with qualitative methods, which judge the character of the answers.

She starts from the success criteria that her team defined for the chatbot and builds a strong empirical evaluation on them. The results show how the chatbot performs against those criteria and make it possible to optimize the prompts. Running the prompt in a test production setting helps, since its quality is hard to know otherwise.